A TypeScript application that wants Claude's output incrementally during an automated tool loop needs the runner to hand back `BetaMessageStream` objects, one per turn. That behavior is requested in the same parameters object that holds the model, token limit, messages and tools. For the beta tool runner in the Claude TypeScript SDK, the property to set is `stream: true`, as in this call that uses your own `calculateSumTool`.

```typescript
const runner = client.beta.messages.toolRunner({
  model: "claude-opus-5-6",
  max_tokens: 1024,
  messages: [{ role: "user", content: "What is 15 + 27?" }],
  tools: [calculateSumTool],
  stream: true
});
```